**Q: I copied a Python snippet for Claude on Vertex AI and it has `project_id="your-project-id"` in it. I figured that's just a label, so I was going to put in a name like "my-claude-test". Does it matter what I type there?**

It does matter. The `project_id` argument of `AnthropicVertex`, the Vertex AI client in the Anthropic Python SDK, is not a free-form label. The string `"your-project-id"` is a placeholder, and you need to replace it with the actual ID of your Google Cloud project. To find that ID, open the Google Cloud Console and look in the project selector. Then paste it into the call that creates the client:

```python
from anthropic import AnthropicVertex

client = AnthropicVertex(region="global", project_id="your-project-id")
```